**Q: I'm running a quarterly review with `/pre-meeting` in Claude for Financial Advisors. I assume the tax data it pulls is limited to that quarter?**

No. The tax data doesn't follow the review's timeframe. The `/pre-meeting` skill in Anthropic's Claude for Financial Advisors plugin, which builds a client review prep doc, tells Claude to pull the look-back report for the most recent filed tax year from the estate platform (for example Wealth.com). That holds whether the review is quarterly, annual or ad hoc. The report covers the tax year, filing status, AGI (adjusted gross income), taxable income, federal and state tax, capital gains, dividends and deductions, and the federal and state bracket tables. Claude is to take these as the estate platform reports them.